**Q: Is there a way to check from code whether my app can actually reach the Claude API?**

Yes. You can verify connectivity to the Claude API programmatically in three steps. First, create an API key, which you do by logging in to your Claude Console account; the API needs a valid key for requests. Second, use that key to make a test request to the API. Anthropic's Getting started documentation has an example you can follow. Third, verify that the request succeeded. That check can include examining the response status code, the response body, and any error messages that come back.